Diego, a contractor setting up a dental group's computers, has spent an afternoon hand-typing policy files for Claude in a text editor. He isn't sure that his values are valid or which ones his provider requires.

Claude Desktop on third-party (3P) has an in-app configuration window that makes most settings easier to configure. Diego opens it from **Developer → Configure Third-Party Inference…**. The window validates values, which answers his first worry, and it shows per-provider requirements, which answers his second.

When the configuration is ready, he doesn't have to copy it into policy files by hand, because the window exports directly to `.mobileconfig` or `.reg`. Writing an MDM profile, registry policy or bootstrap response himself remains possible; in that case he starts by learning the managed and local locations that the app reads on each platform.